A logistics company runs an operations dashboard that shows every action its agent attempts and why each one ran, paused or was blocked. The developer wrote a strict switch over the values she had seen so far, with an exception for anything else, so one unfamiliar string would crash the dashboard.

In Claude Managed Agents (beta), tool-use events such as `agent.tool_use` record each permission check in an `evaluation` object. Its `type` names the permission policy that produced the outcome: `always_allow`, `always_ask` or `auto`. Under `auto`, an `ask` or `deny` outcome also carries a `reason_code`, such as `high_risk` or `indeterminate`.

A client should be written to tolerate an `evaluation.type` or a `reason_code` that it does not recognize. For the dashboard, that means replacing the exception with a fallback branch that records the unknown value and keeps processing events.